The Unreal Meeting SDK versioning reference in the partner-built Zoom plugin for Claude gives a compatibility practice about the wrapper, meaning the Unreal package of the Zoom Meeting SDK. It advises confirming that a wrapper API is available in two places, the C++ path and the Blueprint path. In its own words: "Confirm wrapper API availability in both C++ and Blueprint paths." The reference is part of the anthropics/knowledge-work-plugins repository on GitHub.